The load balancer in front of a coffee roaster's Claude request reviewer accepts connections from the whole internet, and the developer wants a security group rule that admits only Anthropic. The reviewer is an AI security server: the HTTPS service that Inference hooks, available only to Claude Enterprise organizations, call for an allow or deny verdict.

Anthropic's calls to that server originate from two CIDR blocks, and the rule should list both:

```
160.79.104.0/21
153.61.216.0/21
```

These blocks belong to Anthropic's published outbound IP ranges. Anthropic publishes inbound ranges on the same page, and those are the wrong ones to copy, because they don't cover all of these source addresses. The rule reduces exposure but does not authenticate anyone. The blocks carry other Anthropic egress traffic too, so the server keeps verifying each request's signature.